`has_more` is the response field that shows whether a Claude Enterprise group's member listing continues, and it can be `true` even on a page that is not full. The Admin API endpoint `GET /v1/organizations/rbac_groups/{rbac_group_id}/members` returns only people who are current members of your enterprise's organizations. As a result, a page might hold fewer entries than the `limit` you requested while further results remain. The size of a page is not evidence that the list has ended.